**The `voyageai` Python library**

`voyageai` is the Python library for VoyageAI, the embedding provider that the Claude Academy course "Building with the Claude API" recommends for RAG (retrieval-augmented generation) pipelines. It supplies the client used to generate text embeddings, which are numerical representations of a text's meaning. Install it from a notebook cell as the first implementation step:

```bash
%pip install voyageai
```